**Three header gaps behind Zoom Windows build errors**

Build errors against the Zoom Meeting SDK for Windows can come from the SDK's own headers. `YUVRawDataI420` gets only a forward declaration in `rawdata_renderer_interface.h`. `meeting_audio_interface.h` is not included by `meeting_participants_ctrl_interface.h`. The headers also leave out a standard include:

```cpp
#include <cstdint>
```

These three dependency bugs are the finding of zoom-meeting-sdk-windows, a skill in the partner-built Zoom plugin hosted in Anthropic's knowledge-work-plugins repository, whose Build Errors Guide covers the fixes.